# How to continue, fork, and tune a session in Claude Code

The steps below rely on behavior that arrived in Claude Code 2.1.257, dated September 1, 2026.

## Continue an existing session in the background

```
claude --resume <session-id> --bg
```

If nothing is running that session, it continues under its own ID. Earlier versions silently started a copy in this situation. A copy can still be made, and since this release Claude Code announces it, so read the output to learn which case you got.

## Branch off into a new background session

Run `/fork` inside the conversation. The new background session keeps the prompt cache of the original conversation. The reason lies in how the fork learns about its git worktree: that briefing used to be a change to the system prompt, and the release turned it into an ordinary message.

Choose `--resume` with `--bg` when the same session should carry on, and `/fork` when you want a second session that grows out of the current conversation.

## Change effort without changing your default

1. Open `/effort`.
2. Press `s` to apply the level to the current session alone. The `/model` command has the matching key.

A new model may come with a default-effort hold. Launching with `--effort` was changed to lift the hold for that one session; it no longer lifts it permanently. If you drive the session through Remote Control, an effort level picked on claude.ai takes effect during the hold as well.